Build with WordPress, a plugin in the Claude plugin marketplace, lets users build four kinds of things with Claude: WordPress themes, plugins, custom blocks and online stores. The plugin's listing says that Claude "writes clean, well-structured code" across several situations, which it names as scaffolding a block plugin, making changes to a theme, adding commerce to a site and starting a brand new project.